Every Monday, someone on a subtitle-editing team opens Anthropic's website, checks what each model can handle, and edits a config file by hand. The file decides how much transcript the editor sends at once and which options appear in its model picker. One skipped Monday left a wrong number in place for a month.

The Models API removes that chore. It lets an application query a model's limits and capabilities programmatically, so the editor's own code can ask about Claude Haiku 5.5 (`claude-haiku-5-5`) and use the answer. The documented figures for this model include a 1M token context window, which is the space a request has to fit in, and 128K tokens of maximum output on the synchronous Messages API. The subtitle team can have its service look up the limits through the Models API when it starts and delete the hand-edited entries.